**In what order do I call MessageAccumulator's methods?**

*Terse question:* Anthropic PHP SDK, Claude stream, `MessageAccumulator`. Call sequence?

*Answer:* `MessageAccumulator` collects stream events into one complete message, in four steps. Create it with a static factory method, `forMessages()` for a regular stream or `forBetaMessages()` for one from `->beta->messages`. Pass it every event with `accumulate($event)` inside the `foreach`. After the loop, ask `isComplete()`, which catches a stream that ended early. Only then fetch the result with `message()`.

```php
use Anthropic\Lib\Streaming\MessageAccumulator;

$accumulator = MessageAccumulator::forMessages();

foreach ($stream as $event) {
    $accumulator->accumulate($event);
}

if (!$accumulator->isComplete()) {
    throw new RuntimeException('The stream ended early');
}

$message = $accumulator->message();
```

Here `$stream` is the return value of `$client->messages->createStream`, called with named parameters on SDK v0.5.0+.